An oncologist acting as site investigator wants to know two things from a draft protocol: how scans will be judged and stored, and whether every visit needs a head-to-toe exam.

Anthropic's clinical-trial-protocol skill, in the healthcare plugin of the anthropics/healthcare repository, covers both in protocol Section 8.2. For imaging, it lists the assessment criteria as RECIST v1.1, modified RECIST or WHO criteria, and it has images stored in PACS in DICOM format. The draft also specifies the modality (CT, MRI, PET, X-ray or ultrasound), anatomical coverage, and central imaging review if applicable.

For physical examinations, the skill separates two kinds. A complete examination of all body systems takes place at baseline and at the final visit. At interim visits the investigator performs a directed examination focused on findings related to the intervention.